# Troubleshooting: an MCP group's channel is marked inactive

**Symptom.** You look for a Model Context Protocol (MCP) working group or interest group and find its channels marked inactive and its documentation archived.

**Likely cause.** Those are the two things that happen when an MCP group is retired. The outcome is identical for both kinds of group, but the routes to it differ.

**If it was a working group** (a group led by Leads that builds a concrete solution), one of three things applies:

- *Retirement was proposed and approved.* The group's Lead or a Core Maintainer put forward the proposal, giving a rationale, and a Core Maintainer or a Lead Maintainer approved it.
- *The work was finished.* A working group that has completed every planned deliverable is retired, so retirement need not signal a failure.
- *The work stopped.* A sustained period with no active work also leads to retirement.

**If it was an interest group** (a group led by Facilitators that discusses a problem), Core Maintainers or Lead Maintainers retired it. They may do so once the group is no longer active or no longer needed.

**What to do next.** See whether another current MCP group covers your topic, and join the Discord channel that its charter names. If none does, `#wg-ig-group-creation` on the MCP Discord is where proposers can ask for working group sponsorship and where the interest group creation template is filled out.